**Walking through every service account in an organization**

When an organization has more service accounts than fit on one page, the Claude API hands back a cursor with the results. The cursor is opaque, so it is passed along as received rather than being a page number. Read it from the response field `next_page`, send it in the `page` query parameter of the next List Service Accounts call, and stop once `next_page` comes back null. Each call uses an `org:admin`-scoped OAuth access token, not an Admin API key.

```
GET /v1/organizations/service_accounts
GET /v1/organizations/service_accounts?page=<cursor from the first response>
```